Priya leads customer analytics at a beauty retailer where in-store purchases, online orders and loyalty records sit in separate systems, and the website and shops run on their own. She needs to rate both problems.

Two rows of the readiness matrix in Anthropic's Enterprise AI Transformation Guide for Retail apply. Customer data infrastructure scores 1-2 when data is fragmented across POS (point of sale), e-commerce and loyalty with no unified view, 3-4 when a CDP (customer data platform) is implemented with basic segmentation, and 5-6 with real-time unified profiles and automated privacy controls.

Omnichannel integration, meaning how well channels work together, scores 1-2 when channels operate independently, 3-4 with shared inventory visibility and some data flows, and 5-6 for a seamless customer experience across all touchpoints. Priya's company lands at 1-2 on both rows.